**What goes in the data-handling row for tool search?**

*I maintain an internal wiki table of Claude API features and have blanks for this one: ZDR, HIPAA, and what gets stored.*

For `/v1/messages` requests with the `tool_search` tool, the entries are:

| Column | Value |
| --- | --- |
| Zero data retention (ZDR) | Eligible, with restrictions for Covered Models |
| HIPAA | Not eligible |
| Stored after the response | Nothing |

Tool search is a server-side tool that Anthropic runs. On each call, it searches the tool definitions included in that request in memory, and nothing is kept once the response is returned. Record the two statuses separately, since they differ, and keep the Covered Models qualifier beside the ZDR entry so that it doesn't read as unconditional.